# How to disconnect a Slack workspace from Claude Tag

A pairing links a Slack workspace to your Claude organization so that `@Claude` can run there. Revoking it deletes the workspace's Claude data permanently, so read the deletion list before you begin.

## Steps

1. Go to **Claude's access > Channels > Slack** in Claude Tag admin settings.
2. On the **General** tab, find the workspace under **Connected workspaces**.
3. Click **Disconnect** on its row.
4. Type the workspace's name to confirm, then click **Disconnect**.

If **Enable Claude Tag in Slack** is currently off, look for the same list under **Claude Tag in Slack** in Claude Tag admin settings.

## What happens right away

Claude stops responding in the workspace's channels immediately, and your organization is no longer billed for Claude usage there.

## What Anthropic deletes

Deletion begins the moment you confirm, runs to completion in the background, and can't be undone. It covers:

* The workspace's sessions and their transcripts, including members' direct-message conversations with Claude in that workspace
* Channel, workspace and direct-message memory
* Routines set up in the workspace's channels, and the artifacts published from those channels
* The workspace's scopes (the workspace and channel levels where settings are made), with their instructions and bundle bindings
* The links between members' Slack accounts and Claude accounts

## What you see afterward

The workspace no longer appears in **Connected workspaces**. When it was the only one you had connected, the top of Claude Tag admin settings reports that it was disconnected from Slack and shows a **Reconnect** button. That button reopens the pairing dialog, where you redeem a fresh code obtained by sending `@Claude connect` in Slack.